**Worked example: charging Claude Code costs to teams with the Claude Code Analytics API**

A finance partner asks for yesterday's estimated Claude Code spend per team. Allocating costs by team or project is a standard use of the Claude Code Analytics API, alongside watching spending patterns, following productivity over time and spotting which teams and users gain the most from Claude Code.

Records name an `actor`, so the organization supplies its own lookup from actor to team. The lookup needs two kinds of keys. Developers who used OAuth, the usual route, arrive as `user_actor` entries carrying `email_address`. Usage under an API key arrives as an `api_actor` entry carrying `api_key_name`.

```python
from collections import defaultdict

TEAMS = {
    "developer@example.com": "payments",
    "search-team-key": "search",
}

def cents_by_team(records):
    totals = defaultdict(int)
    for record in records:
        actor = record["actor"]
        if actor["type"] == "user_actor":
            name = actor["email_address"]
        else:
            name = actor["api_key_name"]
        team = TEAMS.get(name, "unassigned")
        for entry in record["model_breakdown"]:
            totals[team] += entry["estimated_cost"]["amount"]
    return totals
```

The Python function adds every record, since one actor may have more than one per day. Amounts are US cents: a single `claude-opus-5-6` entry with `amount` 113 for `developer@example.com` puts $1.13 on payments.

Timing matters for the schedule. The API delivers daily aggregates only, with activity typically landing within 1 hour of completion, which suits a next-day chargeback and rules out a live spend meter.